Commercial Legal and Corporate Legal are two of Anthropic's 12 practice-area plugins for Claude. Commercial Legal reviews vendor agreements and NDAs (nondisclosure agreements) against a team's playbooks, and it routes escalations with a plain-language summary for business stakeholders. Corporate Legal handles M&A (mergers and acquisitions): diligence across the data room, disclosure schedules, board consents, and the closing checklist. It can be configured for board work, public-company governance, or entity compliance.